**Fixes for the Claude Tag guest block**

Claude Tag's guest block, which by default keeps Claude from answering in Slack channels that include guest accounts, has three fixes, and any one of them works:

* Remove the guests. Open **Channel details** → **Members** and filter by "guests"; guests show a **guest** badge on their Slack profile.
* Move the conversation to a channel with no guests.
* Ask a claude.ai organization owner to change the guest setting for the channel.

To check the result, mention `@Claude` in the channel. A reply means the fix worked.